`users.Current()` hands back the member at the pager's present position in the Go SDK's pattern for reading all members of an Anthropic organization through the Claude Admin API. It belongs inside a `users.Next()` loop, between the call that creates the pager and a closing `users.Err()` check.

```go
users := client.Beta.Organization.Users.ListAutoPaging(ctx, anthropic.BetaOrganizationUserListParams{Limit: anthropic.Int(10)})
for users.Next() {
	user := users.Current() // ...
}
if err := users.Err(); err != nil { /* handle */ }
```